**Q: I know exactly which file has the answer. Any way to point Claude at it in a huge project?**

Yes, name the document in your question. In a Claude project with retrieval augmented generation (RAG) enabled, referencing specific documents by name helps Claude focus its search.

RAG is the mode that activates automatically on paid plans (Pro, Max, Ultra, Team, and Enterprise) when project knowledge approaches or exceeds the context window limit. Claude then uses a project knowledge search tool to retrieve only the most relevant information. Instead of asking "What's the delivery schedule?", try "What delivery schedule does `supplier-agreement.pdf` give?" Clear, descriptive filenames are also recommended for RAG-enabled projects, since they help Claude retrieve the right information.